**New here. I've got a personal key for Claude Platform. Could that call the Admin API, or do I need something different?**

It can, provided the key is scoped to the organization. The Admin API (the interface for managing organization members, workspaces, invites, and API keys in code) accepts a personal key or a service account key with organization scope. Send it in the `x-api-key` header or in the `authorization: Bearer` header.

What the key can do is set by the account behind it: a personal key or service account key has the permissions of its linked account. Some endpoints refuse these keys regardless. The service-account, federation-issuer, and federation-rule endpoints accept only an access token with the `org:admin` scope.